**Q: I'm building my first agent with Managed Agents on Amazon Bedrock and would love to hand it a picture or a document as well as typed words. What can a user message contain?**

A user message is made of content blocks, and in the beta Managed Agents API on Amazon Bedrock a block can be `text`, `image` or `document`. Pictures and documents are therefore both covered. The union type that describes a block is `BetaManagedAgentsBedrockUserContentBlock`:

```
BetaManagedAgentsBedrockUserContentBlock =
  BetaManagedAgentsTextBlock
  or BetaManagedAgentsBedrockImageBlock
  or BetaManagedAgentsBedrockDocumentBlock
```

The image and document variants carry `Bedrock` in their type names, while the text variant is named `BetaManagedAgentsTextBlock`.